Before marking the pull request for a Specification Enhancement Proposal (SEP) as ready for review in the Model Context Protocol (MCP) project, an author must have discussed the proposal with the relevant working group and obtained its agreement to act as sponsor. Contributing to a group's work is more open than that: nobody has to be a member of an MCP working group or interest group to participate, and available time is what limits how many groups a person takes part in.